**Reading a Claude model × effort results grid: which patterns to trust**

A cost search on the Claude API often produces a table with model tiers as rows and effort levels as columns, each cell holding an eval score and a cost. A staircase walk visits only some cells and infers the rest, so it matters which patterns are dependable.

| Direction | Quantity | What was measured |
|---|---|---|
| Along a row (more effort, same tier) | Cost | Rose in every row of both measured programs |
| Between rows | Cost | No clean order; bands can overlap |
| Up a column (higher tier, same effort) | Quality | Rose in every measured pair |
| Along a row (more effort, same tier) | Quality | Only weakly monotone |

The first and third lines are the regularities that make the walk work. The fourth is the reason the walk never counts on extra effort to lift a score. In one measured model family, single-run screens placed the high notch below the low notch. The difference fell inside the measured noise band of about ±6, which makes it a tie, and the high notch used 1.7× the tokens.

The second line warns against reading cost off a row's position. A cell in a more capable tier is not automatically dearer than a cell in the tier beneath it.

The third line carries the weight, so the search plan should name it as an assumption in plain words: quality rises with tier when effort is held fixed. "Every measured pair" is evidence from other workloads. If yours bends the pattern, the walk discards cells it should have kept. The registered confirm, a check committed to before the search, exists partly to expose that error.